**Retiring Managed Agents resources while keeping their records**

When a Claude Managed Agents workspace has a session, an environment and an agent that you no longer need, you can stop them counting against workspace quotas without losing their records. That operation is archiving, and it differs from deleting, which removes a record entirely and exists only for some resources. In the Anthropic Python SDK each resource has an `archive` method in the `beta` namespace: `client.beta.sessions.archive`, `client.beta.environments.archive` and `client.beta.agents.archive`.

```python
from anthropic import Anthropic

client = Anthropic()

# session, env and agent are existing objects
client.beta.sessions.archive(session.id)
client.beta.environments.archive(env.id)
client.beta.agents.archive(agent.id)
```